More than 400M SDK downloads a month, four times the level earlier in the year: Anthropic gave these numbers on July 28, 2026, saying the 400M mark had recently been surpassed and that the 4x increase had come during that year. The protocol behind those downloads, which Anthropic called the industry standard for connecting AI agents to applications, is the Model Context Protocol, or MCP.